A pipeline that uploads a plugin to a Claude Enterprise organization and then looks it up again performs both a write and a read on the Plugins API. Permission to write does not bring permission to read with it. No second key is needed, since multiple scopes fit on a single Enterprise Admin API key. For this upload-then-read flow, the key needs both `write:plugins` and `read:plugins`.